A commercial real estate broker researches a different county every few weeks. Each time, he finds himself explaining the same preferences and the same method from scratch, and he would like his research tool to carry them forward.

The MAIA connector for Claude lets him do this. MAIA is a geospatial research engine for questions about places in the United States, and it organizes its work as projects with a map and a table. Through the connector, users can save notes and reusable skills, and MAIA uses them in later projects. His standing preferences can go in as notes, and a method he repeats can be saved as a skill. The connector's tools include `save_to_maia_memory`, `save_skill` and `list_skills`. When he starts his next county project, MAIA can draw on what he saved.